**Response length in Claude**

Response length is something Claude has to guess at when a prompt says nothing about it, and this is why an answer can come back too long or too short. The fix is an explicit statement of the size you want. "Give me a two-paragraph summary" sets a length in paragraphs, and "Keep this under 100 words" sets a word limit. When you want depth instead, say so with a line such as "I need a comprehensive analysis—length isn't a concern."